**A reviewer flagged our chatbot for accepting a Claude file ID that users paste into a form. The IDs are long strings, so what's the risk?**

The reviewer is right. A file in Claude's Files API is scoped to the workspace it was uploaded in, and any request in that workspace can reference it. Files are not scoped to an end user, conversation or session. If your backend forwards a pasted `file_id` using its API key, the request can reference any file in that workspace, including one uploaded for someone else.

Never accept a `file_id` from an untrusted source. Files that must stay separate belong in their own workspace, accessed only with keys scoped to that workspace.